Leah runs finance operations and doesn't write code. The weekly reports that `@Claude` posts in her team's Slack channel arrive as paragraphs, and she keeps asking for tables. She suspects that a lasting change means asking an engineer to edit a configuration file.

She can make the change herself with a message. Claude Tag, Anthropic's hosted Slack app, has channel memory: instructions that Claude keeps for one channel and reads in every session there. A person adds a convention by telling Claude to remember it in Slack. Leah posts this in the channel:

```text
@Claude remember for this channel: reports go out as tables
```

The convention now persists beyond that thread and applies to later sessions in the channel. Memory is meant for channel conventions like this one, while repository conventions stay in `CLAUDE.md`.